Hearing about something new and seeing it in use are the two purposes that Anthropic uses to tell its developer events apart. The phrase "where you see it in the wild" is Anthropic's description of Extended, the second event for independent developers and early-stage founders. Its counterpart, "where you hear what's new," describes the main event, Code with Claude.